**Isolating the Bash tool's file and network access in Claude Code**

Deciding whether a tool call is allowed, asked about, or denied is the job of permission rules in Claude Code. Isolating the Bash tool from the network and the filesystem is a different job, handled at the OS level by a distinct layer that isn't part of those rules. Claude Code's name for that isolation layer is sandboxing.